**Handling a Claude Fable 5 refusal with null details**

Detection code that looks for a category in `stop_details` will miss some Claude Fable 5 refusals, because that informational object may come back null. A null value means a generic refusal that is not specific to any classifier category. Inspecting `content` is not the way to spot a block either. To catch a classifier block, meaning a request stopped by Fable 5's automated safety checks, test whether `stop_reason` equals `"refusal"` and branch on the result.